**Which prices count toward the risk detection daily limit?**

*Experienced with cloud billing, and caps are usually measured against some specific price basis. For risk detection on self-hosted Claude Managed Agents, is the $2,000 measured on what our provider invoices us?*

List prices are the basis. Risk detection checks stop at a daily spend limit of $2,000 USD at list prices, so the limit is defined in terms of list prices and not your invoice. Billing is a separate matter: each review calls Claude Haiku 5.5 through your server's inference provider, and that provider bills you for the calls. When you work out how close a day's checks could come to the limit, do the arithmetic at list prices.